A wedding-planning service offers an "undo" button everywhere, so its developer assumes that hiding last season's vendor-outreach assistant can be undone too. The plan is to call `.archive()` on the Claude Managed Agents agent (the stored config of model, prompt and tools) in November and bring it back in spring.

Managed Agents has no unarchive operation, and archiving is permanent on every resource. An archived agent, environment, session, vault or credential becomes read-only and stays that way. The seasonal agent should simply be left alone, with its ID kept in config, so that spring sessions can reference it again.

The same warning covers tidying up. `.archive()` is the wrong cleanup step for a session, or for a production agent, environment, vault or memory store. Archive or delete a resource only when its owner explicitly asks for that.